Code that parses a Claude Enterprise cost report must know where the period, the project, the tag value and the money are. The period is in `starting_at` and `ending_at`. The claude.ai project and its tag value are in `group`, shown here without its other fields:

```json
"group": {
  "claude_project_id": "claude_proj_01KGp4eZNug9ri4kE35RSppq",
  "tags": {"claude_project": {"cost_code": "CC-4410"}}
}
```

The figures are in `cost`, under `currency`, `amount`, `list_amount` and `requests`. For the beta report by project and project tag, the Usage and Cost Analytics API returns such rows in the response's `data` list.